When another employee is about to join, an HR partner working in Claude can get a draft of that person's first week, built on the team's own template, with one typed command. The instructions live in a skill the team saved earlier, so the long request need not be written again. In Claude Academy's HR example the skill is named first-week-plan, and typing `/first-week-plan` starts it. A one-time test is to run it in a new chat in the project with the original details and compare the two plans.